Yusuf pushes small documentation commits many times a day. After some of those pushes he sees a prompt proposing a security check, and since he already runs his checks on his own schedule, he would like the prompt gone.

That prompt comes from the Claude Security plugin for Claude Code, which can suggest a scan after a push. It has its own switch:

```
CLAUDE_SECURITY_SCAN_TIP=off
```

With that set, the plugin stops making the suggestion. This switch is separate from the telemetry settings. The plugin counts how often a scan is suggested after a push and reports that through Claude Code's built-in telemetry, and a setting such as `DISABLE_TELEMETRY=1` stops the count being sent to Anthropic. To stop the suggestion itself, Yusuf uses `CLAUDE_SECURITY_SCAN_TIP=off`.